**I figured Anthropic's small business workshops mostly drew tech people. Was that the crowd?**

Not by the account of Lina Ochman, Anthropic's Head of U.S. SMB. In her September 10, 2026 article on the Claude SMB Tour, Anthropic's workshop series for business owners, she reported that 80% of registrants ran companies with 5 to 50 employees. The industries skewed toward the physical economy: construction, manufacturing, logistics, trades and the professional services firms that serve them. Her first lesson from the tour was that AI levels the playing field for non-technical entrepreneurs and their employees. The pattern that surprised her most was how many owners and operators with no software background were using AI to build tools for their own pain points.